**Worked example: turning one sentence into a standup with `/standup`**

Suppose an engineer uses the Engineering plugin from Anthropic's knowledge-work-plugins repository and has connected no tools. The plugin's `/standup` skill still works, because its standalone mode needs only the user's own account of their work. The skill accepts input in two ways. With tools connected, typing `/standup` is enough and Claude gathers everything automatically. Otherwise the user describes what they did, as in the skill's own sample sentence:

"Worked on the auth migration, reviewed 3 PRs, got blocked on the API rate limiting issue."

Claude is instructed to shape such a report into a concise, action-oriented update, following this Markdown template:

```markdown
## Standup — [Date]

### Yesterday
- [Completed item with ticket reference if available]
- [Completed item]

### Today
- [Planned item with ticket reference]
- [Planned item]

### Blockers
- [Blocker with context and who can help]
```

Matching the sentence to the template is direct. The auth migration work and the three PR reviews belong under Yesterday, which holds completed items and includes ticket references if they are available. The API rate limiting issue belongs under Blockers, where each entry should give context and say who can help. Today is for planned items with ticket references.

The sample sentence mentions no plans and names nobody who could help with the rate limiting problem. One of the skill's tips, "Add context," fits here: once the update is generated, the user adds any nuance about blockers or priorities. The skill also suggests running it every morning and asking for a version formatted for Slack, email or the team's standup tool.